**Q: Can I put my own keys in the `_meta` of an MCP result, or is it a fixed schema?**

You can add keys, provided that they follow the naming rules. In Model Context Protocol (MCP) 2026-07-28, the `_meta` of a result has the type `ResultMetaObject`, which extends the general `MetaObject` with result-specific fields:

```ts
interface ResultMetaObject {
  "io.modelcontextprotocol/serverInfo"?: Implementation;
  [key: string]: unknown;
}
```

The one named key is the optional `"io.modelcontextprotocol/serverInfo"`, and the index signature admits additional keys. All `MetaObject` key naming rules apply. A key has an optional prefix of dot-separated labels followed by a slash, and then a name. Prefixes SHOULD use reverse DNS notation such as `com.example/`. Any prefix whose second label is `modelcontextprotocol` or `mcp`, such as `io.modelcontextprotocol/` or `dev.mcp/`, is reserved for MCP use.